**`codeSessionRetentionIncludeSshAndWsl` in Claude Desktop**

`codeSessionRetentionIncludeSshAndWsl` is a boolean managed configuration key, added in Claude Desktop v18.19841.1 (2026-12-01), that deletes idle SSH and WSL Code sessions. In JSON configuration it looks like this:

```json
{
  "sessionRetention": {
    "codeIncludeSshAndWsl": true
  }
}
```

The key is off unless its value is `true`, and it acts only where `codeSessionRetentionDays` is set, so the two keys belong in one configuration. Sessions that are already past the retention period plus 7 days can be deleted soon after a device gets the key. A delete cannot be undone. Files on the SSH host and inside WSL stay.